**Q: How do I read the Claude API feature eligibility tables? If a feature says "Yes" for ZDR, am I fine on any model?**

The tables rate Claude API features for three arrangements: legacy zero data retention (Legacy ZDR), Enterprise Frontier Safeguards ZDR (EFS ZDR, in beta) and HIPAA readiness. Every eligibility column takes one of three values: "Yes", "Yes (qualified)" or "No".

A plain "Yes" marks the feature as fully eligible under that arrangement, but for Legacy ZDR the model matters too. With a Covered Model, one that requires 30-day retention by default, the "Yes" holds only if your organization qualifies to use that model under Legacy ZDR. Citations, for example, is marked "Yes" for ZDR, yet with Claude Opus 5.6 that rating applies under Legacy ZDR only to organizations that qualify.